**Keeping review chatter out of the main conversation**

Luca, a game developer, likes to have Claude Code check his changes before he commits. The checking used to bury his design discussion under pages of review activity, so he had started opening a second terminal just for reviews.

Claude Code 2.1.218 (July 22, 2026) addressed this by changing `/code-review` to run as a background subagent, a helper agent that does its work apart from the main exchange. Review work no longer filled the conversation. The release also kept stacked slash commands as the review target of `/code-review`.

On that version Luca can drop the extra terminal and type the command in the session where he is already working:

```
/code-review
```